Olu's team at a fintech startup has built a nightly report job, and their Anthropic organization already has a service account for it. He needs to attach that account to the reporting workspace and see which other such accounts are attached there. The member methods he used before take users, so he is unsure where to look.

The Anthropic TypeScript SDK has a separate beta resource for this, `client.beta.organization.workspaces.serviceAccounts`. `add` attaches a service account to a workspace and returns `BetaServiceAccountWorkspaceMember`. `list` returns the workspace's service accounts as `BetaServiceAccountWorkspaceMembersPageCursor`.

```ts
// client: the SDK client; params: the request parameters
const accounts = client.beta.organization.workspaces.serviceAccounts;

// POST /v1/organizations/workspaces/{workspace_id}/service_accounts
await accounts.add(workspaceID, { ...params });

// GET on the same path
await accounts.list(workspaceID, { ...params });
```

Both calls take the workspace ID as their first argument. Olu runs `list` after `add` to confirm the new entry.